**`updated_at` is not an activity signal in Claude Academy enrollments**

The `updated_at` field of a Claude Academy enrollment in the Admin API stays the same while a member goes through lessons, unless the status changes, so don't use it to measure activity. In the SDKs it is `UpdatedAt` in C# and Go, `updatedAt()` in Java and `updatedAt` in PHP. Enrollments also leave out scores, quiz attempts, time spent and progress through a course's lessons.